An IT director at a law firm gets three requests in one week. An associate wants something to ask research questions, a litigator wants help with a case spread over many files, and a paralegal wants assistance inside the documents and email she has open all day.

Anthropic's guide "Claude for the legal industry" names three products that legal teams and law firms can use, and they line up with these requests. Claude is for chat and research, which fits the associate. Claude Cowork is for matter-level work across files and apps, which fits the litigator. Claude for Microsoft 365 is for the hours spent in Word, Excel, PowerPoint and Outlook, which fits the paralegal if those are her applications.